A mobile developer keeps asking the backend engineer, Tomás, what each of his FastAPI paths accepts and returns, because none of them is written up. Tomás wants that documentation generated. In Anthropic's claude-code-setup plugin, the claude-automation-recommender skill suggests an api-documenter subagent, a specialized Claude instance for API documentation generation. Four signals trigger the recommendation: REST endpoints such as Express routes or FastAPI paths, a GraphQL schema in `.graphql` files, an existing `openapi.yaml` or `swagger.json`, and routes without docs. Tomás's service shows the first and the last. The template generates OpenAPI specs and endpoint documentation. It is set to the sonnet model, and its tools are Read, Write, Grep and Glob.